Sending a conversation to Claude and reading the response is the part of an integration that carries over to Amazon Bedrock's `bedrock-runtime` endpoint, because that work belongs to the Messages API, which is supported. A nightly script that submits batches or a report that pulls usage figures from Claude Platform's API is a different matter. Such code calls API endpoints that `bedrock-runtime` does not support, and the full set of them is Usage and Cost, Compliance, Admin, Models and Message Batches.